Amenities, policies, location details and highlights are among the things a person can learn about one particular Airbnb property without leaving the question at the level of a general search. In Claude, this property-level information comes from a Desktop Extension found in the plugin marketplace on claude.com, listed there under the name Airbnb Search & Listings.